On Sunday evening a fitness instructor has five posts written and a week of back-to-back classes ahead. One announcement should go out now; the others need to be spread over the coming days without her stopping mid-class to publish them.

Typefully, the social media scheduler on Claude's marketplace, covers both cases once it is connected to Claude. Its listing names two requests that match her evening: "Schedule posts at your best times, or publish right away" and "Plan your week ahead on your content calendar." She can ask Claude to lay out the week on her content calendar, schedule four posts at her best times, and publish the announcement right away. For that last one, the listing's condition applies: nothing goes live immediately unless she explicitly confirms it.